**Naming sessions automatically**

Kofi handles several support tickets a day, each in its own Claude Code session, and he struggles to tell the sessions apart. He kept a notepad that matched sessions to ticket numbers, though his branch names already contain the number.

A hook can supply the name. Claude Code 2.1.152 (May 27, 2026) let `SessionStart` hooks set the session title through the output field `hookSpecificOutput.sessionTitle`. A `SessionStart` hook is one that Claude Code runs as a session begins, and the release applied the title setting both on startup and on resume. Kofi can write a `SessionStart` hook that works out the ticket number and returns it in `hookSpecificOutput.sessionTitle`, so new and resumed sessions alike carry a title he recognizes.